`SDKTaskStartedMessage` announces the beginning of a task in the TypeScript Agent SDK. It is a system message with `subtype: "task_started"`, and it always carries `task_id`, `description`, `uuid` and `session_id`. The optional `task_type` names the kind of task. Examples are `"local_bash"` for Bash commands and Monitor watches, `"local_agent"` for subagents, `"mcp_task"` for background MCP tool calls, and `"remote_agent"`.

```typescript
type SDKTaskStartedMessage = {
  type: "system";
  subtype: "task_started";
  task_id: string;
  run_id?: string;
  tool_use_id?: string;
  description: string;
  subagent_type?: string;
  task_type?: string;
  is_backgrounded?: boolean;
  spawn_depth?: number;
  parent_task_id?: string;
  workflow_name?: string;
  prompt?: string;
  ambient?: boolean;
  uuid: UUID;
  session_id: string;
};
```